**Discovery check for an OAuth-protected MCP server**

Two `curl` requests, neither carrying a token, confirm that an HTTP-based Model Context Protocol (MCP) server advertises its authorization setup. For a server running at `http://localhost:3000/mcp`:

```bash
curl -i -X POST http://localhost:3000/mcp
curl http://localhost:3000/.well-known/oauth-protected-resource/mcp
```

The first command should print a `401` status with a `WWW-Authenticate` header. The second should print the Protected Resource Metadata (PRM) document, in which you should find the server's own URL and the issuer of its authorization server. Run this check before attempting the full login flow.